**I want to debug a bad response by pulling the copy that EFS retained. Where do I find it?**

That depends on your setup, and you may not be able to read it. With Enterprise Frontier Safeguards (EFS) access on Claude Platform on AWS, where EFS is in beta, workspaces configured to retain data may keep copies of API requests and responses. A copy existing doesn't mean that your team can open it.

Your team can read a copy in only two situations. The first is that you have connected **Safety Case and Transcript storage**. The second is that Anthropic flags the copy for your review. If you haven't connected that storage and the exchange wasn't flagged, the retained copy isn't readable by your team.